Alternative investments that sit among a custodian's positions are not held away, so they are never added to the figures from an alts platform. Matching them fund by fund is impossible, since the platform check yields a count or totals without fund names. Where an alts platform was read, Claude notes the custodian's alternatives on the held-away alts line and cites both systems. Where none was read, that line isn't written, and the positions appear among the custodian's other holdings with a citation to the custodian. These instructions come from `/pre-meeting` in Anthropic's Claude for Financial Advisors plugin.